Creating a journal entry, querying financials, managing accounts receivable and accounts payable (AR/AP), or analyzing revenue and software-as-a-service (SaaS) metrics can each be requested from Claude in plain English. That claim comes from the Claude marketplace listing for the plugin that links Claude to a user's Rillet general ledger, which is listed under the name Rillet.